**Q: Code execution tool and ZDR: eligible or not?**

Not eligible. ZDR stands for zero data retention, and the Claude API's code execution tool falls outside it. The tool works by giving Claude a sandboxed container in which it runs Bash commands and creates, views and edits files. The data in that container is retained for up to 30 days. If Claude writes a script or an output file in the container during a request, treat it as container data that can be kept for as long as 30 days, and don't assume it disappears the moment the response comes back.